**RevenueCat plugin for Claude Code**

The RevenueCat plugin is listed in the Claude marketplace at claude.com/marketplace/plugins/revenuecat. It lets developers manage their RevenueCat in-app purchase backend directly from Claude Code. The listing summarizes its purpose as "Set up RevenueCat, integrate it, and access data." Three platforms are supported by the plugin: iOS, Android, and Web.